**Scope is `api://<APP_ID>/.default`, so I set the rule's `audience` to `api://<APP_ID>`. Claude API exchange denied. Why?**

You probably have v2.0 tokens. A Workload Identity Federation rule, which decides which tokens can be exchanged for Anthropic access tokens, compares `audience` with the Microsoft Entra token's `aud` claim exactly, and `aud` depends on the token version:

- v2.0: the client ID of the app registration that represents the Claude API audience, the bare `<APP_ID>` GUID.
- v1.0: the identifier URI that you passed as `resource`, for example `api://<APP_ID>`.

Decode a real token and paste its `aud` value into the rule. For v2.0, this field of the rule's `match` block looks like:

```json
"audience": "<APP_ID>"
```

Pinning the audience this way also makes the rule refuse tokens that Entra issued for other applications.